The owner of a small bakery's ordering bot wants to try one prompt from a terminal, but escaping quotes inside a JSON body keeps breaking his command. The Anthropic CLI, `ant`, sends a Messages API request from typed flags, so there is no JSON body to write by hand:

```sh
ant messages create --model claude-opus-5-6 --max-tokens 1024 --message '{role: user, content: "Hello"}'
```

Here `messages` is the resource and `create` is the action. `--model` selects `claude-opus-5-6`, `--max-tokens` is set to 1024, and `--message` carries one user turn. Structured flags such as `--message` accept relaxed YAML with unquoted keys, as shown, or strict JSON. The flag is repeatable, and each `--message` appends one element to the array. He replaces "Hello" with his own prompt and runs it.